**Restricting proxy inbound traffic with no cloud firewall available**

Without security groups or a network firewall, a VM's inbound restrictions have to be enforced on the machine itself, for example with nftables. This is the approach for the VM that hosts the self-hosted Agent Proxy (public beta), which Claude Code self-hosted runners send their traffic through. Three extra allowances are required: IPv6 neighbor discovery, loopback, and responses to connections the VM opened. The rule set should already be active when the proxy starts and should survive a firewall service reload. Keep the existing SSH session open until a fresh SSH login succeeds.